"Cyber at the Frontier, Level 1," Anthropic's 90-minute virtual workshop on using Claude for defense, lists "Plan your first hour" as the last of its five parts. Here participants build an incident response plan that covers the first hour of an incident and names clear owners. The plan is among the items that Anthropic says attendees leave with.